**Q: Can I give a Slack channel a Claude Tag bundle while looking at that channel's settings, or do I always have to go through the bundle itself?**

You can do it from the channel's side, and the same steps work for a workspace. At `claude.ai/admin-settings/claude-tag`:

1. On the **Channels** tab, open the workspace's or channel's page.
2. Under **Claude's access**, select **Add**.
3. Choose **Bundle**.
4. Pick the bundle.

A bundle added to a workspace is inherited by the channels in that workspace, while one added to a channel covers that channel. If the channel is public, anyone who joins it gets the access that the bundle grants. Start a new top-level thread to test, because the change takes full effect only in new threads.